**Completion alerts and automatic Remote Control in Claude Code**

A person who wants a terminal bell or a desktop notification when Claude Code completes a task picks between them with `preferredNotifChannel`. Having Remote Control connect on its own as each session begins takes another key, `remoteControlAtStartup`. Neither is limited to a particular settings file, so they work in user, project and local settings as well as in the managed settings an organization deploys.